A warehouse automation team already has its own loop for calling the Claude API and wants its agent to work in both a carrier's website and a desktop labeling program. The team keeps that loop instead of adopting the tool runner, the SDK's built-in agentic loop. The beta browser and computer toolsets in the Python and TypeScript SDKs support this, with the routing left to the team.

For each call, read its `toolset_name` and find the instance with the matching `toolset_name` (`toolsetName` in TypeScript). Answer the call through that instance's `tool_result` method (`toolResult` in TypeScript). Within a turn, keep one failure record for the browser and another for the computer instead of a single shared flag. When a call is skipped after a failure, reply with the skipped-call text of the toolset it belongs to, since each toolset has its own.